A data team has a Claude Mythos model write long warehouse transformation scripts, which sometimes stop halfway through a query. They currently paste the fragments together by hand and want an AWS route where the output continues cleanly.

Resumable Messages do this in beta (header `resumption-2026-10-08`): a paused turn returns a resumption token that the next request sends back with the complete blocks. On AWS, Mythos support exists only on Bedrock, outside AWS GovCloud:

| Route | Mythos models listed |
| --- | --- |
| Amazon Bedrock | Claude Mythos 5.1, Claude Mythos 5 |
| Amazon Bedrock (bedrock-runtime), InvokeModel only | Claude Mythos 5.2, Claude Mythos 5.1 |
| Claude Platform on AWS | none |

Claude Mythos 5.1 is the one version on both Bedrock lists. Choosing Claude Mythos 5.2 means bedrock-runtime and InvokeModel, because Converse isn't supported.